**Q: Am I right that the matter-workspace skill in Anthropic's ai-governance-legal plugin only comes into play if I type its slash command?**

No, its description names broader triggers. The skill, found in the claude-for-legal repository, manages matter workspaces, each of which holds one client's or engagement's context apart from the rest. It is meant to be used in three situations. The first is any work that spans multiple clients or matters. The second is when the user says "new matter", "switch matter", "list matters" or "close matter". The third involves no direct request about workspaces at all: it applies whenever a substantive skill needs to know which matter it is working in. Typing `/ai-governance-legal:matter-workspace` with a subcommand remains the explicit way to invoke it.